"Can we switch it off in the admin page for the off-season and switch it back on in spring?" The question comes from the producer of a film festival whose submissions database Claude reaches through a private link.

The link is an MCP tunnel in Claude Enterprise, and the control she has in mind, **Archive**, doesn't work as a pause. Archiving is permanent, and it disconnects all of the tunnel's clusters and hosts. It is the step to take when the festival is removing the tunnel for good.

In that case an Owner or Primary Owner opens the tunnel's page from **Organization settings > Tunnels** in claude.ai. The Owner first selects **Revoke** for each token under **Connect tokens** and **Setup tokens**, because archiving leaves tokens unrevoked. Then the Owner opens the three-dot menu at the top of the page and selects **Archive**.